A developer debugging a signature mismatch in the Anthropic Sandbox Runtime (srt) recomputes one test case by hand and gets a different Authorization header. He used today's date and his usual region, and he wonders whether every case needs its own settings.

It does not. All test vectors (the example requests with their expected signing results) in `test/fixtures/aws-sigv4-suite` of the anthropics/sandbox-runtime repository sign with the same inputs. They use the fixed example credentials of the AWS Signature Version 4 test suite, `aws-sig-v4-test-suite`, along with one region, one service name and one date:

- access key ID `AKIDEXAMPLE`
- secret `wJalrXUtnFEMI/K7MDENG+bPxRfiCYEXAMPLEKEY`
- region `us-east-1`
- service `service`
- date `20150830T123600Z`

The expected values were signed with these inputs, so he should redo his calculation with them. The same five values then serve for every other vector in the folder.